**Refusals that revoke nothing, and who retries them**

Some answers to a first token refresh request leave the customer's refresh token intact in Claude Platform Linked billing (Claude Platform OAuth, in beta): `429`, any `4xx` apart from `invalid_grant`, and a `503` carrying both `retry-after` and a top-level `"type": "error"`. Anthropic's Python function `refresh_connection()` doesn't wait or resend in these cases. It writes the original tokens back, clearing the `on_hold` flag, and reports the status as an error, so pausing and trying again after a `429` or such a `503` falls to the calling code. The report comes from `response.raise_for_status()` as `httpx2.HTTPStatusError`.

```python
try:
    access_token, expires_at = refresh_connection(connection_id)
except httpx2.HTTPStatusError:
    ...  # the refresh token was kept: wait, or fix the cause, before sending again
```